**A review conversation about bash tool logging in Python**

Two engineers discuss a service that executes the shell commands Claude requests through the Claude API bash tool (`bash_20250124`). The `session` object holds the persistent bash process, and its `execute_command` method returns a command's output.

```python
import logging

logging.basicConfig(level=logging.INFO, format="%(asctime)s %(message)s")


def execute_and_log(session, command):
    logging.info("command=%r", command)
    output = session.execute_command(command)
    logging.info("output=%r", output[:200])
    return output
```

**Reviewer:** Why two log calls? One at the end could hold both values.

**Author:** A command that hangs or breaks the session never gets to the end. Recording it beforehand leaves a trace regardless. The second call stores the first 200 characters of output after completion. Every command goes through this one wrapper.

**Reviewer:** Where do the records end up?

**Author:** On `stderr`, which is the default.

**Reviewer:** Then nothing keeps them yet. Point them at a file or at our logging pipeline. I also can't tell which request produced a line. Add what ties a record to the request in our application, such as the end user and the `tool_use_id` that matches a `tool_result` to Claude's call.

**Author:** Agreed. Does logging finish the security work?

**Reviewer:** No. Logging each command and its output lets us audit what ran, and it is one of the controls that come in addition to isolating the session. Another is limiting the shell process's CPU, memory and disk, which `ulimit` is one way to do.